More reasoning from Claude can be requested in words at two scopes. For work that is multistep throughout, the system prompt carries "This task involves multistep reasoning. Think carefully before responding." and every turn is covered. If just one message is demanding, finish it as follows, and that turn alone is affected:

```text
Please think hard before responding.
```

Each nudges adaptive thinking on Claude Platform toward more thought.